Where does a Claude file edit actually happen, and which data handling options cover the call? The edit runs on the developer's side, because the feature behind it, the text editor tool, is a client-side tool executed in the developer's environment. A call to the `/v1/messages` endpoint with the `text_editor` tool has eligibility for two programs. One is HIPAA readiness. The other is zero data retention, where Covered Models are subject to restrictions.